**When claude.ai or Cowork won't install a plugin**

Most unsupported pieces of a Claude plugin are simply skipped by the app that can't use them, but one folder prevents the whole plugin from being installed on claude.ai and in Cowork. That folder is a top-level `bin/` directory. If neither app will install a plugin, look at the plugin folder's top level, beside `.claude-plugin/`, and check whether a directory named `bin/` is there.